Batching an agent loop on the Claude Batch API, as shown in the Claude Cookbook's cost guide (August 9, 2026), involves four steps. Every record the loop could have requested is pre-fetched. Those records are inlined into one request per task. The shared system prompt keeps an explicit cache breakpoint, though cache hits in a batch are best-effort. Only the terminal tools, the ones that record a decision, are attached. The relevant Python request parameters, where `casefile(c)` builds the inlined records:

```python
"system": [{"type": "text", "text": SYSTEM_PROMPT,
            "cache_control": {"type": "ephemeral"}}],
"tools": terminal_tools,
"messages": [{"role": "user", "content": casefile(c)}],
```